# The life of an OAuth token for an MCP server in Claude Code

Claude Code reaches remote tools through Model Context Protocol (MCP) servers, and an HTTP or SSE server may require an OAuth 2.0 sign-in. After that sign-in, Claude Code keeps a token and sends it with later requests. A server can stop accepting the token, which it signals with the status `401 Unauthorized`.

Claude Code does not send you back to the browser at the first rejection. It makes another attempt, and the kind of attempt depends on the stored login. A login that includes a refresh token, the credential used to obtain a new token, lets Claude Code refresh the token and repeat the request. A login without a refresh token leads Claude Code to connect once with no token at all. Should the server answer that unauthenticated connection, its tools work while you are signed out, and Claude Code deletes the token that was rejected.

Either attempt can fail. When the server turns that second try away as well, the `/mcp` list marks the server as needing authentication. Recovery is then manual: run `/mcp` at the Claude Code prompt, select the server, and sign in from its menu.

The same menu ends a login on purpose. Selecting a server in `/mcp` and choosing **Clear authentication** makes Claude Code delete that server's stored tokens. Where the authorization server supports revocation, Claude Code also asks it to revoke them. Some services keep a list of the apps connected to your account, and if the one you signed in to does, remove Claude Code from that list too.